**What operating an MCP tunnel in Claude Enterprise involves**

An MCP tunnel in Claude Enterprise runs on a tunnel stack that an organization deploys on Kubernetes with Helm or on a Linux host with Docker Compose. The stack includes `tunnel-client` (the tunnel client, which holds long-lived outbound connections to Anthropic), `setup` (the setup component), and `mcp-proxy` (the stack's proxy, which connects to the organization's MCP servers). Three kinds of reference information shape how a team runs it.

Configuration is the first. The tunnel stack is configured through proxy settings and chart values. Routes are one example of configured behavior: the port and protocol that `mcp-proxy` uses to reach each MCP server are whatever the routes specify.

Credentials and limits come second. The credentials that a tunnel uses have set lifetimes, and the feature is subject to maximums. Both tokens and certificates expire, so a running tunnel needs someone to track expiry dates and plan renewals. Setup tokens are used each time `setup` runs against `api.anthropic.com`. If the organization has a Claude IP allowlist, it applies to both setup tokens and connect tokens.

Releases are the third. Each release of MCP tunnels in Claude Enterprise is published with a version and digests. Helm, cluster nodes, and Docker reach `us-docker.pkg.dev`, or the organization's own registry mirror, over TCP 443 during an install or upgrade. Verification with cosign happens before an install or upgrade and needs `us-docker.pkg.dev` and `tuf-repo-cdn.sigstore.dev`, also over TCP 443.